**Q: I assumed `traces/` holds only training cases, so I pass the folder to my analysis subagent. Anything wrong with that for a Claude eval loop?**

That assumption is wrong. The eval runner writes a trace for every case, so the folder also contains held-out test transcripts that the analyzer subagent must never open while hill-climbing a Claude-powered app. Filter before handing anything over. Take the ids in `_state.json.train_ids` and list the previous round's matching files by exact path:

```
vN/traces/<id>_rep<k>.json
```

Here `vN` is the round directory and `<k>` the repetition number. Alternatively, copy just those files into a scratch directory. In both cases, tell the analyzer to read nothing else under `traces/`.